**`Invalid JSON syntax: <parse error>`**

This message from `claude plugin validate` in Claude Code means that a file couldn't be parsed as JSON. The file at fault is either the manifest or the plugin's `hooks/hooks.json`. Correct the JSON and validate again. A broken `hooks/hooks.json` has an effect at run time too: until it is fixed, a session still loads the plugin but leaves out the hooks defined in that file.